**Telling a scan error from a scan finding**

A `reason` on a plugin version's content scan can mean two different things: a concern the scan found in the files, or an explanation of why the scan itself ended in an error. Code that acts on `reason` alone can confuse them, so check `status` beforehand. The second meaning applies when the Plugins API returns a `content_scan` object whose `status` is `errored`, and in that case the object has no `assessment`.